An insurance quoting tool has a home-made dial: for tricky policies the code hands Claude a large token allowance for reasoning, and for simple renewals a small one. That allowance is the `budget_tokens` parameter of extended thinking, the way the team configured Claude's reasoning on an earlier generation. The team is now upgrading to a Claude 4.6 or later model on the Claude API.

On Claude 4.6 and later models, the migration path is to leave extended thinking for adaptive thinking and to govern how deeply Claude thinks with effort. The dial survives, but it now sets effort instead of a token count.

The switch cannot be put off past Claude 4.6: Claude 4.7 and later models answer a request containing `budget_tokens` with a 400 error.